Everyone on Jamal's support team talks about asking Claude questions across the company's chat and files. His own sidebar shows nothing of the kind, even after he scrolls through every project.

The missing item is the Claude enterprise search project, labeled "Ask Your Org" or "Ask" plus the name an Owner chose. Three checks cover the case where it isn't appearing in the sidebar. First, Jamal verifies that he is using a Team or Enterprise plan, since enterprise search is available on those Claude for Work plans. Second, he asks an Owner to check that the feature is enabled for the organization. Third, he tries refreshing his browser, or signing out of Claude and back in.